An engineer on a news-monitoring service wants the API to drop old web search results from a growing conversation, and needs to know what a request must carry to switch that on.

The feature is context editing on the Claude API. It is in beta, so requests enable it with the beta header `context-management-2025-06-27`. In the Python SDK, the call goes through `client.beta.messages.create`, the header value goes in `betas`, and the strategy goes in `context_management`:

```python
response = client.beta.messages.create(
    model="claude-opus-5-6",
    max_tokens=4096,
    messages=[{"role": "user", "content": "Search for recent developments in AI"}],
    tools=[{"type": "web_search_20250305", "name": "web_search"}],
    betas=["context-management-2025-06-27"],
    context_management={"edits": [{"type": "clear_tool_uses_20250919"}]},
)
```

Here `clear_tool_uses_20250919` is tool result clearing, specified by type alone, so all of its other options take their default values. The same header also covers the second strategy, thinking block clearing.